**Timeline: how n8n's AI Workflow Builder took shape**

This sequence follows the Claude customer case study on n8n, a platform for building AI workflows and agents. The AI Workflow Builder is its chat-based tool for creating workflows with Claude.

1. **Since 2023.** n8n was already shipping AI features.
2. **First attempt.** The team had the model generate a workflow's underlying JSON directly. Producing a whole workflow in one shot required the model to understand the full schema, every node definition and all connection logic at the same time. JP van Oosten, Engineering Manager of n8n's AI team, said models "haven't seen more than maybe 10,000 n8n workflows, compared to millions of TypeScript code files."
3. **Redesign.** n8n moved to a tool-based architecture. Claude adds nodes one at a time, then connects and configures them through discrete function calls.
4. **Run-up to launch.** Claude's documentation helped with specifics such as prompt caching. Anthropic's team reviewed n8n's implementation so the launch would go smoothly from a rate-limiting perspective.
5. **Production.** The first iteration shipped roughly two months after the concept.
6. **After launch.** The design evolved into a multi-agent system, with specialized agents managing different parts of workflow creation. The prompts became heavily tailored to Claude Sonnet 4.5. Early experiments in which Claude generates code in place of tool calls showed promising results with more capable models.
7. **Under exploration when the case study was written.** The version described presented a completed workflow only at the end. The team was exploring whether building node-by-node or subgraph-by-subgraph, as experienced users do, might give a tighter feedback loop.